Existing data from before key setup is a category that a customer-managed encryption key (CMEK) on Claude Enterprise leaves under Anthropic's key. It means anything written before the customer's key takes effect, which happens up to a day after the key is added. Search indexes from that period follow a related rule: the indexed content stays under Anthropic's key until it is updated or deleted. Revoking the customer's key doesn't lock that indexed content.